When a system uses the wrong data store, or remains a monolith even though it should be split, the associated risk is scaling limits. That pairing of examples and risk comes from the `tech-debt` skill, part of the Engineering plugin in Anthropic's anthropics/knowledge-work-plugins repository. Among the skill's six kinds of technical debt, the category that holds these two problems is called architecture debt.